Anthropic read its March to September 2026 Claude Code usage trends as a sign that developers were aiming a harder-working, better-informed Claude at bigger and more open-ended tasks. In sessions of that kind, Anthropic said, the economic impact of context engineering (deciding what context Claude receives and how) is compounded. Its advice to developers had two parts: confirm that every piece of context provided is necessary, and have as much of that context as possible read from cache.